To stop Claude from calling tools in a Messages API request, use the `tool_choice` parameter with its `none` option, available since February 27, 2025. A developer whose conversation already contains `tool_use` and `tool_result` blocks has further flexibility: as of that date, such a request can leave out `tools` entirely, which was previously required alongside those blocks.